**Our owner says the sharing toggle is enabled for our Claude organization, yet I still have no option to share my skills. I assumed the org setting was all it took. What else could block it?**

Your role is the next thing to look at. When an organization uses custom roles in Claude, the organization-level sharing toggle in Organization settings > Skills is only one of two requirements. The role assigned to you must also have the capability named Share skills with groups enabled. Without it, the option to share a skill stays hidden for you even though the toggle is on. Check with your organization owner and mention that capability by name.